**Q: Claude ran some code earlier in my chat, and now it ignores my linked bank accounts. Why?**

A chat that already ran code or made files, or that started from an artifact, can't use accounts linked through Personal Finance (in beta on Pro, Max, and Ultra plans in the US). Start a new chat outside of a project. For other cases where Claude doesn't use your accounts, update the app on iOS or Android, ask Claude to use your linked accounts, and check that Plaid, the bank connector, is on under "+" and then "Connectors." If it still doesn't work in the app, go to claude.ai in a browser and start a new chat with the same account.